Blocks are the pieces that make up a reply from the Claude API, and together they can hold more than the answer people read. Two kinds of block are common. Thinking blocks contain Claude's thinking before the answer. Text blocks contain the answer itself. An app that handles Claude's replies should expect a reply to include content beyond the text meant for its users.